Bundle credentials in Claude Tag fit four needs. The first is letting Claude, working from Slack, call a service that accepts an API key, a password or a private key. The second is rotating secrets from a pipeline or a secrets manager. The third is auditing which credentials a Bundle holds, and the fourth is making Claude stop using one of them. Your systems handle these through the Claude Tag API, a beta that is open to Claude Enterprise organizations only.